A city library's catalog-assistant agents run on Docker Compose, with an extra file for the egress gateway and a custom project name. The administrator is about to upgrade self-hosted Claude Managed Agents and wants each Compose command to cover the whole stack.

Two environment variables, set in the terminal where Compose commands run, handle this. If the stack uses extra Compose files, list every file in `COMPOSE_FILE`. The list includes `docker-compose.yml` itself and any `docker-compose.override.yml`. If the stack has a custom project name, export it as `COMPOSE_PROJECT_NAME`.

For a stack with an egress file and the example project name `library-agents`:

```bash
export COMPOSE_FILE=docker-compose.yml:docker-compose.egress.yml
export COMPOSE_PROJECT_NAME=library-agents
```

A stack that also has `docker-compose.override.yml` adds that file to the list. The administrator sets these variables before stopping any running work.